A real estate brokerage runs its Claude prompt checker on a web framework that parses JSON automatically. The developer serializes the parsed object again to check authenticity, and the signatures don't match even though the secret is correct.

This is one of two details behind most verification bugs in Inference hooks, available only to Claude Enterprise organizations. An AI security server, the HTTPS service that Anthropic calls for verdicts, must compute the HMAC-SHA256 over the body exactly as received, before any JSON parsing or re-encoding. A re-serialized object need not reproduce the bytes that Anthropic signed.

In a Python `BaseHTTPRequestHandler`, read the bytes first and build the signed payload from them, with `message_id` and `timestamp` taken from the `webhook-id` and `webhook-timestamp` headers:

```python
body = self.rfile.read(int(self.headers.get("Content-Length", 0)))
payload = f"{message_id}.{timestamp}.".encode() + body
```

Parse the JSON after the signature checks out.